The organization a user picks while signing in, together with that user's existing permissions, determines access when Claude is connected to this shared team workspace. Work done there stays sorted into Spaces and Channels so that the rest of the team can locate it and build on it. These are the terms stated in the Claude marketplace listing for the Type plugin.